**Design note: limiting side effects in the MCP Inspector CLI**

The MCP Inspector CLI (`mcp-inspector --cli`) is used in CI pipelines, shell one-liners and coding agents to check Model Context Protocol servers. Several of its behaviors keep a run from doing more than was asked.

**Server text cannot drive the terminal.** Tool and server names, descriptions, results, resources and error messages all come from the server, and the CLI makes all of them terminal-safe before printing. In human-readable text, control characters are swapped for visible stand-ins, so ESC appears as `␛`. In JSON output they are escaped as `\uXXXX`. This stops a server from rewriting the terminal, setting the clipboard or spoofing the window title. Scripts lose nothing, because the parsed JSON is unchanged.

**Probing for a UI does not run the tool.** An MCP App is a UI that a tool ships as a `ui://` resource. The `--app-info` flag reports that resource with its CSP and permissions, and the tool is not called, even though the method is `tools/call`:

```bash
mcp-inspector --cli <server> --method tools/call --tool-name my_tool --app-info
```

With `<server>` replaced by a real target, this prints one JSON line with fields such as `hasApp`, `toolName`, `resourceUri`, `csp` and `permissions`. A pipeline can use it to decide whether it needs a browser before invoking anything.

**One broken tool does not end a listing.** A probe failure, such as an unreadable UI resource or a malformed `resourceUri`, is reported in a `resourceError` field, and the probe does not abort.

**Completion needs no connection.** The `--completion bash|zsh|fish` option prints a shell completion script for `mcp-inspector` and exits without connecting. Regenerate the script after an upgrade to pick up new flags.